**Finding a service account's role per workspace**

*Q: Listing a service account's workspaces: do I get its role in each one too, or only the workspace IDs?*

You get the role as well. In the Claude API, every entry returned by List Workspaces For Service Account (`GET /v1/organizations/service_accounts/{service_account_id}/workspaces`) includes a `workspace_role` field, which is the role that the service account holds in that particular workspace. One possible value is `workspace_admin`. In the example response it sits beside the workspace ID in each entry, as in this excerpt:

```json
{
  "workspace_id": "workspace_id",
  "workspace_role": "workspace_admin"
}
```

The call needs an OAuth access token with the `org:admin` scope; Admin API keys are not accepted.